A teacher who wants to use AI with student data responsibly faces several questions: what can be handed off, which ethical concerns matter most, and which personal limits to set. Claude Academy addresses these in its course AI Fluency for K-12 Educators, in the lesson on ethics and responsible AI use. By its end, an educator can bring Delegation and Diligence, meaning the choice of what to give AI and the ownership of what it returns, to student data decisions. The educator also names the concerns that feel most important and writes them up as personal commitments.